To have Claude work with freee Accounting, HR, Invoice or other freee products, a user can add freee's official plugin. That plugin, named simply freee, appears in the Claude plugin marketplace on claude.com. According to its listing, the work with those products is done through the freee Remote MCP server.